Forced tool use, meaning a `tool_choice` of type `tool` or `any`, is unsupported on Claude Sonnet 5.6. The parameter is `toolChoice` in Java and PHP and `ToolChoice` in C# and Go. Both message requests and the token counting endpoint return this 400 error:

```text
tool_choice: type "tool" and "any" are not supported for this model.
```

When migrating from Claude Sonnet 5, Sonnet 4.6, Sonnet 4.5, Sonnet 4, Haiku 5.5 or Haiku 4.5, send `{"type": "auto"}`, say in the prompt when the tool applies, and handle answers that contain no tool call.